TLS 1.3 will be required by the Claude API in the future. It is also the recommended fix today for a client whose handshake fails against P-384 keys, which the certificates for `api.anthropic.com`, `platform.claude.com`, and `claude.ai` are changing to. The other available fix for that failure is enabling the P-384 curve, `secp384r1`.